**Old connect token revoked, MCP tunnel healthy, three clusters, Claude Enterprise. Anything left to clean up?**

One step remains. In each cluster where you stored the new connect token in a new Kubernetes Secret, delete the old Secret. It's the one whose name you recorded from `tunnel.connectTokenSecret` in your Helm values just before you set the new name there. Do this after the Owner's revocation, as the last step of the replacement.

A cluster where a secrets tool writes the token is different. There you kept the same Secret and restarted the pods by changing `tunnel.tokenVersion`, so it has no old Secret to delete. From now on, don't roll back to a revision that names an old Secret.